**How does Anthropic get into our S3 bucket?**

*Cloud engineer, new to Claude. If the bucket sits in our account, what grants Anthropic access, and is there groundwork before I build anything?*

Access comes from roles that you create in your own cloud account. In Enterprise Frontier Safeguards (EFS, beta) customer-owned storage, those roles let Anthropic reach the Amazon S3 bucket that holds a workspace's Sealed Safety Data. The groundwork is a policy change: update your cloud organization's policies so that they allow access from select external accounts. With the policies in place, create the bucket and its encryption key, and then the roles. Connecting the bucket in the Claude Console and testing the setup comes last. Keep automation from deleting the roles, because losing them stops the bucket from working.